The `sub` value is the user identifier that a Sign in with Claude (beta) OAuth app receives for a person. It is different for each app: the same person gets one `sub` in one app and another `sub` in a second app. Two apps can therefore lead to two accounts. Keep sign-in on one production app for the life of your integration.